A partial response is the incomplete content that an application may hold after a Claude API stream is interrupted. Because a stream delivers content in increments, the chunks received before the interruption may be only part of the reply. Code that consumes a stream should be written to handle this case. In the Python SDK, a program can record whether the stream finished before it treats the output as whole:

```python
complete = False
try:
    with client.messages.stream(
        model="claude-opus-5-6",
        max_tokens=64000,
        messages=[{"role": "user", "content": "Write a story"}]
    ) as stream:
        for text in stream.text_stream:
            print(text, end="", flush=True)
    complete = True
except anthropic.APIConnectionError:
    print("\nConnection lost. The text above may be incomplete.")
```